People with no engineering background can build internal tools purpose-built for their own workflow, according to Michael Truell. He contrasted this with how programming worked for the longest time, when computers couldn't fill in gaps and every step had to be spelled out exactly. Building software, he told Anthropic, is starting to resemble work with a human colleague. Asking a group of helpers to build parts of your software is how he pictures it in Cursor, the AI coding platform he co-founded.